More than 10,000 users had uploaded their own design systems, and cache efficiency on the Claude Agent SDK stood at about 90%, when Anthropic published its case study on StackBlitz. The company credits the caching figure with lower inference costs, both for workflows with high traffic and for long-running ones. Both numbers describe Bolt, the StackBlitz product that builds applications from natural language.